Scores from earlier rounds of tuning a Claude-powered app were produced under the grading criteria in force at the time, so they cannot simply be carried forward once those criteria are edited. All variants need grading again, the size of the movement in grades needs measuring, and the user helps decide whether the existing rounds remain valid. These steps are required whenever an eval's rubric is changed partway through a hill-climbing loop.